**Agent output freezes while an approval prompt is open**

*Rust SDK, Claude Managed Agents. `approve()` asks on stdin, and until I answer, nothing else prints. Is the stream broken?*

No, your loop has stopped reading it. The basic event loop for Managed Agents (beta, under `client.beta()`) answers one tool call at a time:

```rust
while let Some(event) = stream.try_next().await? {
    match event {
        Event::AgentToolUse(call) if call.evaluated_permission == Some(Permission::Ask) => {
            confirm(&call.id, approve(&call.name, &call.input)).await?;
        }
        _ => {}
    }
}
```

Here `approve` is your own prompt, and `confirm` is your helper that sends the allow or deny decision. `try_next()` runs again only after the match arm finishes, so a slow approval holds up every later event. A slow custom tool has the same effect. Move that work into `tokio::spawn`, or `spawn_blocking` for blocking code.